Checking consent mechanisms and privacy notices, managing mechanisms for cross-border data transfer, answering inquiries from a supervisory authority, guiding product teams on privacy by design, and examining vendors' data processing agreements (DPAs) for compliance are all recurring jobs for in-house counsel. Together they make up the common in-house legal touchpoints for the General Data Protection Regulation (GDPR) named by `compliance-check`, a skill in the legal plugin of Anthropic's knowledge-work-plugins repository.